**Q: Why would `chat.distinct_conversation_count` go up while artifact numbers wander between objects? Our users haven't changed how they work.**

Both effects fit the session rule that the Claude Enterprise Analytics API introduced on November 20, 2026 for Chat and Cowork unified. The List User Activity endpoint reports this usage in two objects, `chat` and `sessions`, inside `chat_cowork_unified_metrics`.

Under the new rule, a chat counted in `chat.distinct_conversation_count` on each day that it received a message. That held even when the message itself counted in `sessions`, so the figure could be higher than before. Artifact counts could also move between `chat` and `sessions`, which means a drop in one object may simply be a shift to the other. The rule reached chats gradually.